A proven domain for a Sign in with Claude app (beta) is one that you've shown you control, by adding the DNS TXT record that the Claude Console gives you under **Prove your domain**. The proof covers the domain itself and its subdomains, so proving `example.com` also covers `auth.example.com`. Once proven, the domain stays proven.